**Q: New to MCP here. Is there a way for my client to learn about a server before it connects?**

Yes, MCP Server Cards were designed for that. SEP-2127, a Model Context Protocol proposal created on 2026-01-21, introduced them as a standardized, self-contained format for describing MCP servers. A card is a structured metadata document holding static information about a server, so a client can read it without establishing a connection. From it, the client can automatically discover the available transports, the protocol versions and guidance on how to connect. This is called pre-connection discovery. SEP-2127 is Final and kept as a historical record, so check the current MCP specification and its changelog for authoritative requirements.